Security for custom Claude skills includes three rules about secrets, downloads and outside services. Sensitive information such as API keys or passwords should not be hardcoded in a skill. Any skill you download should be reviewed before you enable it. Access to external services should go through appropriate MCP connections. A skill is a directory centered on a skill.md file that can also contain executable scripts, which Anthropic advises adding with caution.